**Q: Claude Code over Microsoft Foundry: safe to paste in PHI if the subscription has the HIPAA configuration?**

Don't paste it. HIPAA readiness, the arrangement for organizations that handle protected health information (PHI), doesn't cover Claude Code through Microsoft Foundry, so those sessions must stay free of PHI.

The confusion is understandable, because Claude in Microsoft Foundry is otherwise an eligible service for HIPAA readiness once you have a Business Associate Agreement (BAA) with Anthropic, the HIPAA configuration on the Azure subscription and, for deployments hosted on Azure, a BAA with Microsoft. Meeting those conditions doesn't bring Claude Code sessions into scope. Claude Code is also not the only exclusion, so review "What HIPAA readiness does not cover" before sending PHI through Foundry.